**Which Zoom Phone endpoints manage the numbers an account uses for its custom outgoing caller ID, and where do I read account settings?**

Both fall under the Accounts tag of the Zoom Phone API, which has 4 operations according to the Phone reference in the Zoom plugin for Claude. One lists an account's Zoom Phone settings. The other three share a path and list, add and delete the phone numbers for an account's customized outbound caller ID:

```
GET    /phone/account_settings                       listZoomPhoneAccountSettings
GET    /phone/outbound_caller_id/customized_numbers  listCustomizeOutboundCallerNumbers
POST   /phone/outbound_caller_id/customized_numbers  addOutboundCallerNumbers
DELETE /phone/outbound_caller_id/customized_numbers  deleteOutboundCallerNumbers
```

The names on the right are operation IDs. The API base URL is `https://api.zoom.us/v2`.